`onInitialize`, a callback of `IZoomVideoSDKVideoSource` in the Zoom Video SDK for Windows, takes three arguments: an `IZoomVideoSDKVideoSender*`, an `IVideoSDKVector<VideoSourceCapability>*` listing supported capabilities, and a suggested `VideoSourceCapability&`. The Zoom plugin's Send Raw Video example stores the sender and adopts the suggested `width`, `height` and `frame`, the last being the frame rate. These values replace the 1280x720 at 30 fps that its constructor sets by default.

```cpp
void VideoSource::onInitialize(IZoomVideoSDKVideoSender* sender,
                                IVideoSDKVector<VideoSourceCapability>* support_cap_list,
                                VideoSourceCapability& suggest_cap) {
    m_sender = sender;
    m_width = suggest_cap.width;
    m_height = suggest_cap.height;
    m_fps = suggest_cap.frame;
}
```